# Accept, decline or cancel: the outcome of an elicitation (TypeScript Agent SDK)

The three strings `"accept"`, `"decline"` and `"cancel"` are the possible values of `action`, the outcome field of one hook input in the TypeScript Agent SDK. Alongside it, `mcp_server_name` always identifies the MCP (Model Context Protocol) server. `content` (`Record<string, unknown>`), `elicitation_id` and `mode` (`"form"` or `"url"`) are optional, so a check on `action` alone does not make `content` defined for the compiler. The event is `"ElicitationResult"` and the type is `ElicitationResultHookInput`.

```typescript
function acceptedContent(input: ElicitationResultHookInput) {
  return input.action === "accept" ? (input.content ?? {}) : undefined;
}
```